An infrastructure engineer at a manufacturing firm, Wen, reaches Claude through Amazon Web Services and has copied a colleague's command for capping a workspace, which points at `api.anthropic.com` with a bearer token. On Claude Platform on AWS, the Set Workspace Rate Limits endpoint is called at a regional host, with curl signing the request from AWS credentials:

```bash
curl https://aws-external-anthropic.$AWS_REGION.api.aws/v1/organizations/workspaces/$WORKSPACE_ID/rate_limits/$RATE_LIMIT_ID \
    -H 'Content-Type: application/json' \
    -H 'anthropic-version: 2026-10-21' \
    --aws-sigv4 "aws:amz:$AWS_REGION:aws-external-anthropic" \
    --user "$AWS_ACCESS_KEY_ID:$AWS_SECRET_ACCESS_KEY" \
    -H "x-amz-security-token: $AWS_SESSION_TOKEN" \
    -H "anthropic-workspace-id: $ANTHROPIC_AWS_WORKSPACE_ID" \
    -d '{"limits": [{"type": "fast_itpmca", "value": 0}]}'
```

Compared with the copied command, the host changes, `--aws-sigv4` and `--user` take the place of the bearer header, and the `x-amz-security-token` and `anthropic-workspace-id` headers are added. The path and the `limits` body stay the same: an integer `value` sets an override for that limiter type and `null` clears it.